**Q: I figured the Text Editor Tool was just for small find-and-replace jobs. Is it any use for real coding work?**

It goes well beyond find-and-replace. The Text Editor Tool, Claude's built-in tool for file access and editing, essentially turns Claude into a code assistant. With it, Claude can read existing code and provide analysis, create new files and functions, modify existing code, set up test files, and refactor code across multiple files.

On Claude 4 and later models (version `text_editor_20250728`), that work runs through four commands: `view`, `str_replace`, `create` and `insert`. Text replacement is only one of them. Your application has to implement those commands, because Claude comes with the tool's schema and not the code that touches your files.